**Q: There's a hardcoded 1568 in our coordinate-rescaling helper, written for Claude Opus 4.1. Safe to leave for Claude Opus 5.6?**

Change it. That number reflects the image limits of Claude Opus 4.6, 4.5 and 4.1: 1,568 pixels on the long edge and 1,568 visual tokens. Claude Opus 5.6 supports high-resolution images automatically, with limits of 2,576 pixels on the long edge and 4,784 visual tokens.

Code that rescales point or bounding-box coordinates has to use the higher limits, because the lower ones can give wrong coordinates. The two old limits happen to share one value while the new ones differ, so check whether your helper uses 1568 for pixels, for visual tokens, or for both.